**Declaring what done looks like for an analyst session**

Sending an agent a message and hoping for a good result is the approach that Anthropic's research-desk workshop (cwc-workshops on GitHub) sets out to replace in Act 3. Its alternative is to state what finished work looks like, provide a rubric, and let the platform's grader hold the line. In Claude Managed Agents this is done at kickoff with one event containing a description of the task, the text of the rubric and a `max_iterations` value. The stub is TODO(workshop-6) in `src/lib/sessions.ts`, and the event type is `user.define_outcome`.